A developer prototyped a chart-making helper on claude.ai, where its first step downloads a plotting library. After the move into a product built on the Claude API, that download step no longer works. The helper is an Agent Skill: instructions in `SKILL.md` and scripts that run in the code execution environment.

The difference comes from platform-specific limits on that environment. On claude.ai, Skills can install packages from npm and PyPI and can pull from GitHub repositories. On the Claude API, Skills have no network access, and packages cannot be installed at runtime. Any instruction to fetch a library or clone a repository mid-task therefore cannot succeed on the API.

For the API version, the developer should remove the download step, list the required packages in `SKILL.md`, and confirm in the Code execution tool documentation that each one is available.